# Who said what in Anthropic's Tome case study

Two people from Tome, the software company behind a Claude-powered AI sales assistant, are quoted in Anthropic's customer case study.

## Ves Stoyanov, Head of AI at Tome

Stoyanov accounted for Tome's evolution from presentations toward sales enablement, or tools that help reps sell. Sales and marketing teams used presentations heavily, yet building the deck was the smaller task. In his words, "they spend more time researching what to include in the presentation rather than making the presentation itself."

He also reported on model selection. When Tome compared Claude to other models for generating sales strategies, he said, Claude consistently delivered better results. On accuracy, "It was better at citing specific information from the source documents instead of making things up." On capacity, "Claude could also handle a larger volume of input data through its longer context window." A context window is the amount of input a model can take in at one time. These are Tome's own evaluation findings, and no Claude model version is named alongside them.

## Sarin Devraj, Tome executive

Devraj spoke about the effect on sales reps. Because Tome automates the research process with Claude, reps can engage accounts faster, and Devraj's comment was "Time savings is huge." Alongside that remark, the case study records the company's expectation that it would improve key sales metrics, naming emails sent, calls made and conversion rates as examples.